**The file ID as a handle in the Claude Files API**

Uploading a file to the Files API yields a file object whose `id` looks like `file_011CNha8iCJcU1wXNR6q4V8w`. Later operations identify the file by that string.

*Use in a prompt.* A Messages API request passes the `id` as `file_id` inside a content block, in place of the file's content. This Python call asks `claude-opus-5-6` for a summary:

```python
response = client.messages.create(
    model="claude-opus-5-6",
    max_tokens=1024,
    messages=[
        {
            "role": "user",
            "content": [
                {"type": "text", "text": "Please summarize this document for me."},
                {"type": "document", "source": {"type": "file", "file_id": file_id}},
            ],
        }
    ],
)
```

The `document` block shown is the minimal form for a PDF or text file. Three optional fields may be added beside `source`: `title`, `context` and `citations`, where `{"enabled": true}` enables citations.

*Inspection and removal.* The same ID drives two management calls in the Python SDK. The first retrieves information about the file, and the second deletes it from the workspace, with no way to recover it:

```python
file = client.files.retrieve_metadata(file_id)
client.files.delete(file_id)
```

*Existence checks.* An application's saved ID may not resolve to a file in its workspace. A list request that names files through `ids[]` query parameters treats such an ID quietly: the ID is absent from `data`, and no error is returned. The application learns which IDs were dropped by setting the returned IDs against those it asked for.

File IDs are server-side references. Any API key with access to the workspace can reach its files, so IDs must never be accepted from end users or other untrusted sources.